A custom tool call in Claude Managed Agents can clear its permission check while nothing has yet happened. Custom tools are run by your application, so clearing the check only hands the work over: your code still has to execute the tool and return a `user.custom_tool_result` event. The signal for this handover is `evaluated_permission: "allow"` on the `agent.custom_tool_use` event, and it should be read as permission to run the call, not as a record that the call ran.